The example ONCALL.md in Anthropic's oncall-kit repository, a fictional on-call policy for a web shop's `#checkout-oncall` channel, states that the kit plugs into the company's existing incident process. Incident severity levels, incident command and stakeholder communications stay with that process, which the incident-response handbook describes. The policy puts the limit this way: "Claude never runs an incident and never communicates to stakeholders beyond this channel."